EFS access that a company provides to its customers stops at those customers. Enterprise Frontier Safeguards (EFS), in beta for customer traffic, lets an approved company's eligible customers use supported Claude models with safety data in a bucket that the company or the customer holds. When one of those customers in turn serves Claude to customers of its own, the downstream customers can't get EFS through the company at the top of the chain.